**A default-workspace membership that cannot be removed**

Even with no explicit membership in place, a service account in the Claude API still belongs to the default workspace. That membership has the role `workspace_user`, applies to every service account in this situation, and is not removable. It can be recognized in the beta `BetaServiceAccountWorkspaceMember` object, where the `implicit` field, which may be a boolean or null, is set to `true`.